**A way back, with an expiry date**

Chloe's trial runner passed, and her manager asks two questions before the wider rollout: how developers avoid losing work, and what happens if things go wrong. She operates Claude Code self-hosted runners (public beta on Team and Enterprise plans) and is updating them because auto mode's checks are moving from Claude Code to the server.

The other runners get the same changes as the trial one. Before restarting them, Chloe has sessions push their work.

If sessions break, the rollback is to have them push their work, undo the changes, and restart the runner when it's idle. That rollback works only until February 16, 2027, so she schedules the rollout well ahead of that date. On-demand runners aren't restarted in either direction; a new session on a newly started runner takes the place of the restart.